# Decision guide: does "AI with Claude on AWS: From Code to Orchestration" match your goal?

This Code with Claude session has a page on claude.com with a "Watch recording" prompt. The questions below compare a developer's goals with what the session's description promised.

**Do you want Claude Code on Amazon Bedrock?** Bedrock was the platform that the description named, and getting Claude Code running there was the first task it listed. The environment that participants were to take away was also on Bedrock.

**Does your team have conventions that the tool should learn?** According to the description, participants would teach those conventions to Claude Code with CLAUDE.md, which served as the session's vehicle for team-specific guidance.

**Do you have everyday workflows that you want to reuse?** The third task was converting such workflows into agent skills. The description presented agent skills as the reusable form that an everyday workflow would take.

**How much time was it meant to take?** The description allotted 45 minutes to the three tasks together: the Bedrock setup, the CLAUDE.md conventions and the agent skills.

**What result was intended?** The session aimed to send participants away with an agentic development environment on Amazon Bedrock, one that the description called "working" and "team-tuned". That outcome was the description's claim about the 45-minute session.

A developer who answers yes to the first three questions has goals that line up with all three of the activities the description listed.